Prompt caching belongs in an application's chat functions by default, according to the Claude Academy course "Claude with Google Cloud's Vertex AI". The feature lets Claude read repeated content from a cache instead of processing it again. The course also advises implementing it early in development. Its reasoning is that most applications use the same tool schemas and system prompts across multiple requests, and the performance and cost benefits are significant when many requests carry similar content.